**Worked example: one full test of the Continue with Claude dialog box**

Priya's team has set up sign-up from their connector, part of signing in with Claude (beta) on Claude Platform. The feature puts a **Continue with Claude** dialog box in front of people who add the connector. The team has deployed to the authorization server that their listing uses, and Priya now runs the test.

She wants to test with her personal Pro account, which isn't the account she uses in the Claude Console. She opens the **Settings** tab of the OAuth app that the live server uses (not the test app), finds the connector under **Connectors**, and selects **Copy test link** from the row's menu. Had she been testing as her Console account, she would have clicked **Test sign-in** on the row. She opens the link as the Pro account.

*New user.* She clicks **Connect**, clicks **Continue with Claude**, and completes the connection. The pages match those she saw on the test server.

*Returning user.* She logs out of the product, returns to the test page, clicks **Test again** and **Continue with Claude**, and finishes. She reaches the account that was just created.

*Login page.* After logging out again, she clicks **Test again** and then **Use a different login**. The product's login page appears. She clicks its Claude sign-in button, completes the connection, and arrives at the same account once more.

The dialog box appeared all three times because the test page shows it at each click of **Connect** or **Test again**. None of these clicks started a review.

To clean up, Priya removes the connector from Claude, deletes the account that the test created in the product, and logs out.